**The 102,400-byte limit on memory text**

102,400 bytes, or 100 kB, is the most UTF-8 text that one memory in a memory store can hold as its `content`. A Terraform configuration can learn how large a memory is without fetching the text, because the size in UTF-8 bytes is reported under both the `basic` and `full` settings of `view`. That number is `content_size_bytes`, a field on the items from the Anthropic provider's `anthropic_beta_bedrock_memories` data source.